Whenever admin requests begin failing with 401, the platform engineer at a ferry-ticketing service closes his terminal and redoes the whole `ant` CLI browser sign-in. A shorter step comes first.

The token he exported to `ANTHROPIC_AUTH_TOKEN` is short-lived, and nothing renews it inside that variable. Running the export again replaces it:

```bash
export ANTHROPIC_AUTH_TOKEN=$(ant auth print-credentials \
  --profile admin --access-token)
```

`ant auth print-credentials --profile admin --access-token` prints the access token of the `admin` profile (the name his sign-in is stored under), and it gets a new token if the old one has expired.

Only when requests still return 401 does he need to sign in again. He should use the same `ant auth login` command as before, whether that had `--admin` or `--scope "org:admin"`, and then rerun the `export` command.